`agent.message` events in Claude's Managed Agents don't include citations for search results. This holds even when every `search_result` block, the content type that supplies your text with a source and title, has `citations.enabled` set to `true`. Managed Agents still requires each of those blocks to include the `citations` field with that value, so the setting has to be sent although no citations come back in the event.